The demand-draft skill in the claude-for-legal litigation-legal plugin tells Claude not to dress up a weak argument as solid. When contract language is ambiguous, authority cuts the other way or a damages theory is a stretch, Claude flags the weakness for the sender and lays out three options: press the point with an alternative framing, drop it and rely on a stronger claim, or keep it as a hook while hedging the language. The flag is marked `[review — strategic call]`.